Labels look correct in the Claude-based router at a custom T-shirt printing shop, yet the developer cannot say whether buyers get answers sooner or feel better served. Two common support metrics fill that gap, and they are useful whether or not a large language model routes the tickets.

Average handling time is how long a ticket takes to resolve from start to finish, and efficient routing can reduce it significantly. Benchmarks vary widely by industry and complexity, but many organizations aim to stay under 24 hours for non-critical issues, such as a question about sizing.

Customer satisfaction (CSAT) scores reflect overall happiness with the support process and are often measured through post-interaction surveys. Effective routing contributes to higher satisfaction. The shop aims for 90 percent or higher, and top performers often achieve at least 95 percent.